**Can my Claude Agent SDK agent give me JSON instead of paragraphs?**

Yes. The Claude Agent SDK supports structured outputs. You define a schema, meaning a description of the fields you want and their types, and the model returns JSON that is validated against it instead of free text. An account-analysis agent that would normally write "HEALTH: At-risk (despite strong usage)" can return this:

```json
{
  "account_id": "A-2201",
  "health": "at-risk",
  "confidence": "high",
  "positive_signals": ["Usage up 40% QoQ", "88% seat utilization"],
  "risk_signals": ["Executive sponsor departure (Feb 4)"],
  "recommended_play": "Identify new champion before renewal. Move conversation earlier."
}
```

The shape is yours to choose, because the SDK checks the response against whatever schema you supplied.